**Effort moves cost and thinking depth in both directions**

Effort, located at `output_config.effort` in a Claude API request, sets how much work goes into the whole response.

```json
{"output_config": {"effort": "low"}}
```

A lower level cuts cost and latency, because the entire response shrinks, thinking included. A higher level is the first step toward more frequent or deeper thinking, and steering from the prompt is the second. Whether Claude thinks in thinking blocks is a separate matter, set by the `thinking` field.